**Q: Need to change titles and prices in Merchant Center, maybe pull a few items. Which part of the Markifact plugin for Claude does that?**

Use the `google-merchant-center-products` skill in the Google Merchant Center by Markifact plugin. It adds, updates and removes Google Merchant Center products through Markifact, so editing a title, changing a price and removing an item all fall under it. The product data it is used for includes titles, prices, availability and identifiers. It is also the skill for regional and local inventory. Promotions, shipping and returns belong to a separate skill, `google-merchant-center-promotions-shipping`. According to the plugin's listing in the Claude marketplace, every change waits for your approval.